**I assumed that leaving a skill out of the `skills` list blocks it completely in the Claude Agent SDK. Is that right?**

Not completely. The `skills` option governs which skills Claude can invoke by its own choice. Direct dispatch, where you send `/<name>` in a prompt, works whether or not the skill is listed. In this Python example, `security-check` is absent from the list and can still be dispatched, provided the SDK has discovered its `SKILL.md` file:

```python
options = ClaudeAgentOptions(skills=["pdf", "docx"])

async for message in query(prompt="/security-check", options=options):
    print(message)
```

If Claude itself tried to invoke that same unlisted skill, the Skill tool would return `Skill security-check is not in this session's skills allowlist`.